**Context editing and fabricated values**

Context editing with `clear_tool_uses_20250919` removes old tool results from a conversation, and with them the values those results contained. Claude Sonnet 5.5 and Claude Sonnet 5.6 can each make up a value that was cleared. The risk is therefore not new to Claude Sonnet 5.6, and it remains after a migration from Claude Sonnet 5.5. Check that an agent using this strategy keeps the tool results it still needs.